**Q: I work on a credit team, and people keep asking me why a particular automated decision came out the way it did. Can Claude help me dig into that if we use Taktile?**

The Taktile connector for Claude covers that kind of lookup. According to its Claude marketplace listing, you can find any decision in Taktile, read the inputs it received and the outcome it produced, and compare versions. So you could ask Claude to locate the decision in question and then go through what went in and what came out. This fits the connector's stated purpose, which is to build, test and explain automated decisions in Taktile, a decision platform for financial services.